A 400 error can appear when an application edits something it already sent to the Claude API, for example by truncating earlier turns, and then replays a `thinking` block generated after the edited point. The block's `signature` records the original conversation, which now differs from the request. Failing with status 400 is what happens by default wherever the API enforces this match on models such as Claude Mythos 5.2 and Claude Fable 5.1. The rule behind the error is the preserved-thinking check.